On the Claude API, the model ID `claude-mythos-5` selects Claude Mythos 5, the model that Anthropic released on June 9, 2026 for defensive cybersecurity work. A model ID is the string that tells the API which model should answer a request. This ID comes with a condition: it works only for an organization that has been verified through one of Anthropic's verification programs, such as the Cyber Verification Program.